**Managed source versus local file in Claude Desktop on 3P**

A managed source in Claude Desktop on third-party (3P) is a macOS managed profile, a Windows registry policy or the Linux managed file. Its effect on local configuration depends on whether it goes beyond the group of keys known as app-behavior keys. If it sets any key outside that group, the managed configuration takes effect and locally written values are ignored. If it sets only app-behavior keys, the configuration remains local and user-editable, apart from the keys that the app takes from the managed source alone.